**From a prompt, PR or spec to a diagram in Miro**

An architecture diagram, a sequence-flow diagram, an entity-relationship diagram (ERD) or a user-journey diagram can be generated by Claude from a written prompt, a pull request (PR) or a spec. The diagram is placed straight on the canvas of a Miro board. What makes this possible is the Miro connector, which links Claude with Miro and is available through the claude.com marketplace.